For Friday's demo to a marina operator, a consultant needs one agent that answers berth-availability questions. There is no repository for this job, and setting up version-controlled files feels excessive.

The Anthropic CLI supports one-off provisioning of a Claude Managed Agents agent without `ant apply`, the command that syncs resource files. The definition goes in as YAML on stdin, and later changes name the agent and a version:

```sh
ant beta:agents create <<'YAML'
# agent definition here
YAML

ant beta:agents update --agent-id ... --version N
```

The price is bookkeeping: he keeps track of the IDs himself, whereas `ant apply` records them in `claude-lock.json`. If the demo becomes a product, there is a further catch. `ant apply` cannot adopt an agent made with `ant beta:agents create`, so a file describing it creates a second one.